A manufacturer's prompt scanner takes eight seconds and returns a long report. The developer wiring it up to screen employees' Claude requests needs to know what answer is expected and how quickly.

Under Inference hooks, a Claude Enterprise feature, the scanner sits behind an AI security server, the HTTPS service Anthropic asks before inference runs. The server must respond within the verdict timeout that the organization configures, which is 5 seconds by default. An eight-second scan misses that default, so the scan time and the configured timeout have to be reconciled.

The answer is a small JSON object called a verdict. This one lets inference proceed normally:

```json
{"action": "allow"}
```

A `deny` verdict rejects the request and carries the user-facing reason in the `deny_reason` field. The developer reduces the report to allow or deny, and writes the reason for the employee who will read it.